**Counting active users from Claude Enterprise analytics rows**

Counting rows gave a user count on the legacy `user_usage_report` and `user_cost_report`, which return one row per user. The same arithmetic overcounts on the Usage and Cost Analytics API (beta) if the request only groups by `actor`, since non-user identities get rows too and unattributed usage arrives as an `actor: null` row. The count lines up again when `group_by[]=actor` is paired with the filter `actor_types[]=user_actor`.